To automate building a business application from a prompt, Claude can examine the prompt and pull context from integrated sources like Google Sheets (Context Analysis), create blueprints showing component flowcharts and data flows (Architecture Planning), and connect with 200+ business tools (Multi-Integration Development). It also keeps the app functional as users refine it in natural language (Iterative Enhancement) and automatically finds and fixes application errors (Error Resolution). Anthropic's customer story describes these five uses of Claude's agentic capabilities as they work on the Spring.new platform.